During code review at a language-learning app, someone spots a new paragraph in the system prompt of an agent running on Claude Opus 5 (`claude-opus-5`). It forces a check with a second model before any edit and was added "just in case."

The agent uses the advisor tool (beta, type `advisor_20260301`, header `advisor-tool-2026-03-01`), where the executor model doing the task consults an advisor model for guidance. The paragraph is Anthropic's checkpoint block for Opus executors, which requires an advisor call before the first file write, edit, or state-changing bash call, and before design, architecture, or risk recommendations.

Precaution is not a reason to include it. Opus executors typically call the advisor at an appropriate rate with no extra prompting, and the block should not be a default. The reviewer should ask for evidence: runs where Opus skipped the advisor on tasks where a consult would have helped. Without that, the paragraph comes out.